Anthropic's 2026 State of AI Agents Report compares agent deployment across three company sizes: startups and small and mid-sized businesses (SMBs), mid-market companies, and enterprises. Enterprises led on multi-step agent workflows at 62%, ahead of mid-market companies at 55% and startups and SMBs at 53%. The same order held for cross-functional or end-to-end agents (20%, 15% and 13%) and for agents operating autonomously with limited human oversight (15%, 12% and 8%).